A biostatistician is asked to look over the statistics in a colleague's draft protocol before it is merged, and she does not want to open every file to find them. The draft came from the clinical-trial-protocol skill in Anthropic's healthcare plugin (repository anthropics/healthcare), which splits the 12 protocol sections across three saved files, called waypoints. `02_protocol_foundation.md`, written in Step 2, holds Sections 1-6. `03_protocol_intervention.md`, from Step 3, holds Sections 7-8. `04_protocol_operations.md`, from Step 4, holds Sections 9-12. The skill develops protocols in modules like this to stay within output limits. Since Statistical Considerations is Section 10, she opens `waypoints/04_protocol_operations.md`; for the study population, Section 6, she would go to the foundation file.